Picture a command-line tool in Rust that must prepare a PDF from the working directory for Claude's Files API. One line does it: name the file's path, await the result and propagate any error, then state the media type. With the Anthropic Rust SDK, the type to import is `anthropic::Upload`, and the constructor for files stored on disk is `Upload::from_path`.

```rust
use anthropic::Upload;

let upload = Upload::from_path("report.pdf").await?.content_type("application/pdf");
```

Data held in memory uses `Upload::from_bytes` instead.